**Once our shopping agent is live, do we keep evaluating it, and against what?**

You do. For production, the run pattern in the commerce-evals skill (commerce-builder plugin, anthropics/commerce-agents) calls for a judged sample of live traffic. Judged means that a judge model scores the transcripts, and it scores them against the same rubrics that the eval suite uses. In this skill a rubric is one PASS condition and one FAIL condition, and the judge is called once per dimension, such as budget respected, no invented availability, or trade-off stated. What decides in production is the trend per dimension over the sampled traffic.